**Q: My understanding is that Step 4 of Anthropic's clinical-trial-protocol skill drafts Sections 8-11 first and works out the sample size at the end. Is that the sequence?**

No, the calculation comes near the start. In the clinical-trial-protocol skill from the anthropics/healthcare repository, Step 4 begins by confirming that Step 3 is complete. Next it carries out the sample size calculation. Only after that does it read the protocol template (taken from the metadata) along with the shared guidance, and then synthesize the content for Sections 8-11. Writing the output files follows, and the last action is updating the protocol metadata and the intervention metadata.